**Reproducing a layout bug with computer use**

Computer use in the Claude Code CLI can track down a visual bug that shows only at certain window sizes. A sample prompt:

```text
The settings modal clips its footer on narrow windows. Resize the app
window down until you can reproduce it, screenshot the clipped state,
then check the CSS for the modal container.
```

In response, Claude resizes the window, captures the broken state, and reads the relevant stylesheets. Computer use is the macOS 14 or later feature that lets Claude see and control apps. Pro, Max, and Ultra plans include it, and Team and Enterprise have it in public beta.